**Getting stronger guarantees than MCP events give by default**

An agent that must act on correct, current state should not trust event payloads alone; it should call MCP tools to read the authoritative data. Repeated events and events out of sequence are cases that both clients and agents should be built to handle. On the server side, stronger guarantees can be implemented by encoding whatever information is required into the cursor, the stream position string that is opaque to clients. These recommendations belong to the MCP Events extension, SEP-3415, created 2026-10-05.